A QA engineer needs a realistic fake reply for a unit test. The code under test switches on activity capture for a Claude organization, and the mock she guessed at, a bare `ok`, hides parsing bugs.

She can base the mock on what the Claude API returns. A successful call to Update Compliance Settings, `POST /v1/organizations/compliance_settings` (beta), answers with HTTP 200 and a `BetaComplianceSettings` object. An example after enabling the Compliance API:

```json
{
  "state": {
    "type": "enabled"
  },
  "type": "compliance_settings",
  "access_transparency": {
    "type": "disabled"
  }
}
```

In this example the top-level `type` is `compliance_settings`, while `state` and `access_transparency` are objects with their own `type`. The `state` field reflects whether the Compliance API is enabled and always arrives in object form, even when the request used the string shorthand.